**Why Claude Code seems unaware of a repository's `AGENTS.md`**

When Claude doesn't seem to know what a repository's `AGENTS.md` instruction file says, the usual cause is a competing file on the project path. Search the working directory and its parent directories for `CLAUDE.md`, `.claude/CLAUDE.md`, or `CLAUDE.local.md`, ignoring your own `~/.claude/CLAUDE.md`. Under Claude Code's default behavior, any match gets read instead of `AGENTS.md`. The exception comes from the **Project instructions** setting: choosing `claude-md-and-agents-md` there stops the found file from displacing `AGENTS.md`.